CISOs (chief information security officers) and security leaders were the intended audience for a 30-minute briefing that Anthropic set for 9:00–9:30 AM PT on Nov 5, 2026. The aim was to explain the capabilities AI currently gives attackers and the adjustments that let a security program keep pace with them. Anthropic titled this webinar "The State of Cybersecurity: What Frontier AI Changes for Security Leaders."